One platform picks Claude Fable 5.2 fast mode by model ID, and the others pick it by parameter. On the Claude API and on both Google Cloud offerings, Anthropic managed and Google managed, the request carries `speed: "fast"`, with prices on the Google managed offering set by Google Cloud. Claude in Microsoft Foundry is the exception. For deployments hosted on Anthropic, the request leaves `speed` out and targets a deployment of `claude-fable-5-2-fast`.